**Isn't Cowork just the same Claude chat with a new name? My team already knows how to prompt.**

It's a different way of working. In a Claude chat, people collaborate with Claude, prompting back and forth to work toward an answer together. In Claude Cowork, people delegate. They describe a task, provide the context and tools it needs, define what good looks like, and come back to finished work. So a person asking for a research memo in Cowork would state the topic, point Claude at the relevant files or connected apps, say what the finished memo should contain, and return when it's done. Your team's chat habits are a starting point, but delegation is the skill to teach.